**A developer still signed in to Claude Code without an API key**

Eight hours is the window in which most keyless Console sign-ins to Claude Code end after a Claude Console organization stops allowing sign-ins without an API key. It is not a guarantee, since certain sign-ins outlast it. Waiting can be avoided by ending the sign-in manually. The logout command depends on where the sign-in came from: one created by `ant auth login` is ended with `ant auth logout`, and otherwise `/logout` does it. The developer then starts `/login` and picks **Create an API key**.